**Q: Atlar admin here. My understanding is that our existing Atlar roles and audit trail still apply when someone queries Atlar through Claude. Correct?**

Yes, according to the Atlar listing in the Claude marketplace. It says the Atlar connector lets Claude query live Atlar data "with the same role-based permissions and audit trail as inside Atlar itself." Role-based permissions means that access depends on the role a user holds, and an audit trail is a record of activity. By Atlar's account, both carry over to queries made from Claude, whether the question concerns bank accounts, balances, cash flows, transactions, payments, forecasts or treasury policies held in the Atlar treasury platform.